A penetration-test reporting tool assembles its own list of conversation turns from a database before each call. The developer is about to switch from `claude-mythos-5` to `claude-mythos-5-2` and isn't sure whether the assembly code quietly rewrites old turns.

This matters because on Claude Mythos 5.2, editing earlier turns invalidates the `thinking` blocks that come after the edit. Any code that builds the Messages API `messages` array itself should be tested against the new model first. The test is a session against `claude-mythos-5-2` with the `thinking-binding-controls-2026-08-01` beta header and `prefix_mismatch_behavior: "drop_block"`, with `input_transformations` logged. Every `prefix_binding_mismatch` entry in that log needs a fix.

After the fixes, the history should stay append-only: new turns go on the end, and earlier content is left alone. The same discipline keeps the prompt cache warm for the tool's long sessions.